Before agreeing to help his team adopt Claude Code, Jonas needs to tell his lead how much time it will take out of a sprint week. He has been guessing half a day.

The Claude Code champion kit gives a much smaller weekly budget for a champion, the teammate who promotes adoption:

- Posting wins and prompts takes about 15 minutes.
- Answering questions in a shared channel takes about 20 minutes.
- Hosting a weekly show-and-tell thread takes about 5 minutes.
- Optional pairing or walkthroughs take 0–30 minutes.

These activities are intended to fit inside a normal working week. Jonas can bring the four figures to his lead to set expectations, and explain that the role should remain a multiplier on his existing work rather than an additional support responsibility.